`.mcp.json` is the file in which the legal-clinic plugin (Claude for Law School Clinics, from Anthropic's claude-for-legal repository) ships its general bucket of connectors. It sits at the top level of the plugin folder:

```
legal-clinic/
├── .mcp.json                          # Clio noted as optional
```

The general connectors are Slack and Google Drive. Slack is used to search messages, read channels and find discussions. Google Drive is used to search, read and fetch documents.